Version 0.8.1 of Ableton Knowledge, Ableton's experimental plugin for asking Claude about Ableton products, brought four changes according to its Claude marketplace listing. Under the heading "What's new in v0.8.1", the listing names searching official release notes for any product, more accurate knowledge base results with clearer article titles, better answers and better video tutorial search.